Anthropic's Enterprise AI Transformation Guide states that "numbers alone rarely inspire action" and that executives and employees need stories that bring data to life. It therefore tells organizations to build narratives around quantified AI results. The guide's illustration is a sales team that uses AI to cut proposal turnaround from 5 days to 2 hours: the advice is to share the story and not just report the metric.